Billing for Claude Models on Google Cloud (Anthropic managed) runs through Google Cloud Marketplace. The offering is the Claude API operated by Anthropic and reached through a Google Cloud project, and what a customer owes for it shows up on the Google Cloud bill. Anthropic sends no invoice of its own. If the customer holds a Google Cloud spend commitment, this Claude usage is credited toward that commitment on the same basis as any other Marketplace purchase.